When a Claude Code background session came back after its agent had ceased to exist, v2.1.216 made the fallback visible: a warning appeared on opening, and work went on with the default system prompt and tools. A silent switch to the default agent was the behavior this replaced. Where the agent could be found, its tool restrictions and system prompt were restored on resume or restart, and the lookup began in the session's own directory provided the workspace is trusted. These rules applied to backgrounded `--agent` sessions.